Two modules of a translation agency's Java system both need Claude's finished reply after showing it live. One module blocks and the other does not. The developer tried pasting the first module's `peek` line into the second and found no pipeline to attach it to.

`MessageAccumulator`, the Anthropic Java SDK helper that assembles streamed events into a `Message`, attaches at a different spot in each mode, and each response gets an accumulator from `MessageAccumulator.create()`. A synchronous pipeline on a `StreamResponse` gains a `peek` step:

```java
streamResponse.stream()
    .peek(messageAccumulator::accumulate)
    .forEach(event -> IO.println(event));
```

An asynchronous stream calls `accumulate(event)` inside the `subscribe()` lambda:

```java
client.async().messages()
    .createStreaming(createParams)
    .subscribe(event -> messageAccumulator.accumulate(event))
    .onCompleteFuture()
    .join();
```

Here `streamResponse` is the result of `client.messages().createStreaming(createParams)`, and `createParams` is a `MessageCreateParams`. Both modules read the result with `messageAccumulator.message()` once the stream is over.